# Inference providers in self-hosted Claude Managed Agents

A self-hosted Claude Managed Agents server is one that you run yourself. To request access, contact your Anthropic account team. The service that receives the server's model calls is its inference provider, selected with `inference.provider` in the server's settings file. Without a change, calls go to the Claude API.

| Value | Destination | Credential |
| --- | --- | --- |
| `anthropic` (default) | Claude API | `ANTHROPIC_API_KEY` |
| `bedrock` | Amazon Bedrock | Your AWS credential |
| `vertex` | Claude Models on Google Cloud (Google managed) | Google Application Default Credentials |
| `foundry` | Microsoft Foundry | Foundry API key or Microsoft Entra ID |
| `gateway` | A model gateway that you run | A key or token that the gateway accepts |

Only `anthropic` requires a Claude API key. With any of the other four values, the server disregards `ANTHROPIC_API_KEY`, `ANTHROPIC_AUTH_TOKEN`, and `ANTHROPIC_BASE_URL`. A single exception exists: a model gateway whose key you tell the server to read from one of those variables.

Agent definitions are independent of this choice as far as model names go. An agent refers to its model by Claude API ID, such as `claude-opus-5-6`, and the server translates that ID for the provider. The same definition therefore runs unchanged under any provider that serves the model. When a model is newer than the server's release, you might have to add it to the server's settings.

Features are less portable than model names. Some tools and agent settings depend on the inference provider, so compare feature support across providers before you select one.